The cost column in a customer-support platform's admin panel never matches the real bill. Its developer traced the gap to one line, which prices every token read from the prompt cache at a tenth of the model's input rate.

No single percentage holds for all Claude models. A prompt cache read, meaning input served from previously cached prompt text, is priced as a share of the base input price:

- 2.5% on Claude Fable 5.2, Claude Mythos 5.2, Claude Fable 5.1 and Claude Mythos 5.1
- 5% on Claude Opus 5.6, Claude Opus 5.5, Claude Sonnet 5.6 and Claude Sonnet 5.5
- 10% on other models

On Claude Mythos 5.2, 2.5% of $8 is $0.20 per million tokens, whereas the panel's formula gave $0.80. On Claude Sonnet 5.6, 5% of $2 is $0.10. The fix is to look the rate up by model.